A platform engineer named Tomás has three jobs in mind for an AI helper on GitHub. Developers should be able to call it from a comment, a team lead should be able to hand it an issue, and one workflow should run fixed instructions. He expects to set a separate mode switch for each case.

With Claude Code Action he does not need to. The action has intelligent mode detection, which means that it selects the appropriate execution mode automatically from the workflow context, with no configuration needed. It detects when to activate in each of his three cases: responding to @claude mentions, responding to issue assignments, and executing automation tasks that come with explicit prompts. Tomás writes the workflows, and the action chooses the mode.